Ingrid, an Owner at a media company, wants to write down which GitHub accounts may connect to Claude: two company organizations, one of them linked for months, plus a freelance developer's personal account.

On a Team or Enterprise plan, she builds this allowed list in the browser. She opens the GitHub section of **Organization settings > Git providers**, clicks **Choose organizations**, selects both organizations in the table, and clicks **Allow**. The long-linked one has to be selected too, since an existing link doesn't make an organization allowed.

For the freelancer she clicks **Allow by name** and types the GitHub username. The same button accepts the name of an organization missing from the table. A prompt may ask her to connect her own GitHub account first, and doing so from that prompt links no accounts. The list restricts linking once **Only allowed accounts can be linked** is on.